**Exporting from a computer account that several people use**

When several people log in to one computer with the same Windows, macOS, or Linux account, Claude Desktop gives them a single shared history. This matters if one of them moves to a new computer in Claude for Government, because the move covers the Claude Desktop data of the logged-in operating system account, including the other people's. Anything that isn't stored on that computer is not part of it. The file that carries all of this is the export zip file, made with **Export…** under **Settings > Import & export**.